A technical writer, Juma, wrote a reusable routine that drafts release notes in its own separate context. After updating his tool, the routine started running off to the side, and he wanted it back in the foreground.

The cause is a change in Claude Code 2.1.218. Skills with `context: fork` now run in the background by default. The opt-out is set per skill, with `background: false`. Juma adds that line to the skill alongside the existing one:

```yaml
context: fork
background: false
```

His release-notes skill then stops running in the background. Any of his other skills that use `context: fork` keep the new default unless he adds `background: false` to each of them, because Claude Code 2.1.218 applies the opt-out one skill at a time.